A museum education officer plans to ask Claude for generative art and wonders what written document comes first and how long it will be. Anthropic's algorithmic-art skill, in the anthropics/skills GitHub repository, specifies it. Claude is told to write an algorithmic philosophy, meaning a manifesto for a generative aesthetic movement, before any p5.js code.

The philosophy should be 4-6 paragraphs long, filled with "poetic computational philosophy that brings together the intended vision," and it should avoid repeating the same points. The output format is a `.md` file.

Two further demands shape the content. The text should leave creative implementation room, because the next Claude interprets it algorithmically. It should also repeatedly emphasize that the final algorithm must feel meticulously crafted, refined through countless iterations, and produced by someone at the absolute top of their field in computational aesthetics.